# Decision Guide: Where Fund-Health Content Belongs in the Claude for Financial Advisors Plugin

Anthropic's Claude for Financial Advisors plugin runs advisor workflows, called skills, in Claude Cowork using data from connected third-party platforms. Its rules file `partials/rules/fund-health.md` decides where fund-health content may appear. The questions below follow those rules in order.

**1. Is the content fund health?**
It is fund health if a connected platform returned it about a portfolio's holdings and it is either a health flag on a fund held or a fund idea beside such a flag. The read that produced it does not change the answer. Content from the platform's fund-health read qualifies, and so does content from a further read such as concentration and flagged issues.

**2. Would it land where a figure is measured against a reference, or in a proposed change?**
If so, it is left out. The file names four places that fund health stays out of:

- a drift table
- a draft plan
- a before-and-after comparison
- a rationale memo

**3. Did it come back from a further read?**
A flag that a further read returned does not go into that read's own write-up. A flag that surfaces in the concentration and flagged issues read, for example, is not reported in the write-up of that read.

**4. Where does it go, then?**
It goes where the running skill puts fund health. The file states the rule in one sentence: "It goes where the skill puts it, whichever read returned it." Flags from the fund-health read and flags from a further read end up in the same place.